**Briefing: Access Control in viaNexus vAST**

**Subject.** vAST, which stands for viaNexus Agentic Service Technology, powers the MCP (Model Context Protocol) server of the financial data marketplace viaNexus. The server is an agent-ready financial data layer meant for LLMs and autonomous AI agents running in Claude, Cursor, ChatGPT or custom Python/TypeScript environments. This briefing covers how agents authenticate, what they may query and how their access grows.

**Authentication.** Machine authentication in vAST is built on OAuth 2.0 (PKCE) with signed software statements. Static API keys are replaced by tokens that are short-lived and scoped, meaning that they expire soon and are limited in what they allow. According to viaNexus, this design eliminates credential leaks in production AI workflows.

**Entitlements.** An entitlement is the right to use a particular dataset, and in vAST it follows from the user's subscription. Permissions apply at the row level and are enforced server-side. Agents automatically discover and query only those datasets that the subscription authorizes. viaNexus states that this guarantees institutional-grade license compliance.

**Changing access.** viaNexus calls its upgrade model "Zero-Redeploy Dataset Upgrades." A client connects once through standard MCP protocols. After that, subscriptions to stock market, corporate event and macro data can be expanded in the viaNexus console, and the client code does not change.

**Attribution.** The statements about eliminating credential leaks and guaranteeing license compliance are viaNexus's own claims about its product.